**The bare `aborted` error in Claude Code versions before v2.1.202**

`aborted`, shown on its own with no further text, was the error that Claude Code versions before v2.1.202 gave when the connection dropped during the binary download. Those versions didn't retry, so one dropped connection failed the download immediately. From v2.1.202, `claude install` and `claude update` retry the download.